Three to four days was how long paralegals needed to analyze a 400-page bundle of agreements against compliance playbooks, which set out the points a contract is reviewed for. Anthropic's customer case study reports that a bundle of that size, with a 300-point compliance check, is now processed in 4-5 minutes. The platform doing this work is Wordsmith, which is built for in-house legal teams and has Claude at its core.